`/workspace` volumes are deleted when their sessions are archived in self-hosted Claude Managed Agents on Kubernetes. This matters after a move from `runc`, the standard container runtime, to gVisor or Kata, the sandboxed runtimes. Sessions from before the move keep running under `runc`, and archiving them is the way to end them. Copy out whatever files you need before you archive.